Automatic beta headers in the Anthropic SDK cover the Claude Managed Agents namespaces but stop short of files, which matters when an application lists one session's files. The Files API is out of beta, yet its `scope_id` filter depends on the Managed Agents beta header, so the caller names that header in the `betas` option. A TypeScript call for a session object named `session` looks like this:

```typescript
client.beta.files.list({scope_id: session.id, betas: ["managed-agents-2026-04-01"]})
```